A consultancy installs the same meeting-room booking assistant for many clients, each under the client's own organization. At one site a turn fails with `thread_unsupported_request`, though identical code works elsewhere.

The assistant uses the Anthropic SDK helper for message threads, a Messages API beta that holds conversations briefly on the server. The API can refuse threads, for example for an organization with HIPAA readiness enabled, and by default the helper passes that error to the application. One option makes it send that turn and every later one without `thread`. In Python (`anthropic` 2.2.0 or later):

```python
thread = client.beta.messages.thread(
    model="claude-opus-5-6",
    max_tokens=16000,
    system="You book meeting rooms.",
    unsupported_request_behavior="continue_unthreaded",
)
```

TypeScript (`@anthropic-ai/sdk` 1.2.0 or later) spells it `unsupportedRequestBehavior: "continue_unthreaded"`. The setting also applies when a continue request returns `thread_not_found` again right after a replay.